**I'm a clinical researcher and I've honestly never used an AI tool. I assumed the Claude Academy science course was for computational people. Would I be lost? I also only get short breaks during the day.**

You are part of the intended audience. AI Fluency for Scientists (beta), a Claude Academy course, is meant for working scientists in the life sciences, whether they work at the bench, computationally or in a clinical setting. No AI experience is needed. Short breaks suit the format as well, since each lesson takes 2 to 7 minutes. Expect to have Claude open while you learn, because most of the lessons are hands-on exercises that you carry out in Claude.